**Lab notes: an empty Bundle that still held access**

*Setup.* A test Bundle in the Claude Tag API (beta, limited to Claude Enterprise organizations) had write access to `acme/docs` and `acme/billing`. An admin then changed the GitHub App installation so that it stopped reaching `acme/billing`.

*Step 1.* Get Bundle Repositories no longer listed `acme/billing`.

*Step 2.* Both the write access list and the read-only list were cleared with Update Bundle Repositories. A read then showed two empty lists.

*Interpretation.* Empty lists don't prove that access is gone. A Bundle keeps access that reads omit, even after both lists are cleared. There are four kinds:

- **A repository the GitHub App stopped reaching**, as here. It can work and be listed again if the repository comes back.
- **A disconnected GitHub organization.** It can likewise work and be listed again if the connection returns.
- **A personal account's repositories.** This can be write access.
- **A GitHub Enterprise host on a port other than 443, or one set up twice.** This can also be write access.

*Remedy.* Change such access in claude.ai. The API offers one exception: adding `owner/*` drops access to repositories that the GitHub App stopped reaching in that GitHub organization. Adding `acme/*` would drop the lingering `acme/billing` access, but that entry goes in the write access list and covers every repository the GitHub App reaches in `acme`.

*Remaining routes.* Unlisted access is one of four ways Claude can keep access after a removal. The other three are a read-only grant also made in claude.ai (when only the write entry was removed), write access from another Bundle of the session, and content that a running session already copied. Updates do reach running sessions, though not immediately.